**Layout of Claude for Healthcare**

Claude for Healthcare, Anthropic's plugin in the anthropics/healthcare repository, is laid out in three directories. `skills/` holds procedures that Claude reads, consisting of steps, templates and domain reasoning. `agents/` holds specialists to which skills and workflows delegate narrow judgments. `workflows/` holds pipeline jobs, which the plugin's README describes as "fan out → verify → roll up" and which are run via `/workflows`.